**How to map the harm element for conversion, trespass to chattels and fiduciary breach**

The claim-chart skill in Anthropic's litigation-legal plugin keeps baseline element lists in `litigation-legal/skills/claim-chart/references/element-templates.md`. The final element differs among these three claims, so each needs its own treatment.

1. **Pick the template that matches the pleaded count.** Conversion and trespass to chattels appear among the intentional torts. Breach of fiduciary duty appears under the fiduciary / corporate heading.

2. **For conversion, list three elements.** The baseline from Restatement (Second) of Torts § 222A requires that the plaintiff owned or had a right to possess the property at the time of conversion, that the defendant committed a wrongful act by exercising dominion inconsistent with the plaintiff's rights, and damages.

3. **For trespass to chattels, list three elements and note the forms of damage.** Sections 217 and 218 of that Restatement supply a possessory interest of the plaintiff in the chattel, intentional interference by the defendant with the plaintiff's use or possession, and actual damage. The template names dispossession, impairment of condition and deprivation of use as such damage.

4. **For breach of fiduciary duty, list four elements and note the equitable alternative.** They are a fiduciary relationship, breach of a fiduciary duty (care, loyalty or good faith), causation, and damages. In equity, the last element may instead be unjust enrichment / disgorgement.

5. **Confirm before mapping.** These lists are a baseline, and the jurisdiction's pattern jury instruction or governing statute controls. Edit the list if local law adds, drops or rewords an element, and record the template, the authority consulted and any changes on the chart's `_elements` sheet.